A finance graduate student preparing a practice report on a regional airline wants an orderly way to describe the pressures on it from customers, vendors, newcomers and rivals. The Industry Dynamics part of the initiating-coverage skill's report template, published in Anthropic's anthropics/financial-services GitHub repository, uses Porter's Five Forces, a framework for analyzing competition in an industry. Each force gets a rating of High, Medium or Low and an explanation:

```
- Threat of new entrants: [High/Medium/Low] - [Explanation]
- Bargaining power of suppliers: [High/Medium/Low] - [Explanation]
- Bargaining power of buyers: [High/Medium/Low] - [Explanation]
- Threat of substitutes: [High/Medium/Low] - [Explanation]
- Industry rivalry: [High/Medium/Low] - [Explanation]
```

After the five ratings, the template lists three key industry trends. The student numbers them 1 to 3 and writes a description and an impact for each one.